"Can I shrink the history anywhere I like and still return Claude's earlier reasoning?" asks the developer of a chess-coaching app. The app sends Claude's thinking blocks back with each request and wants the opening moves of a long lesson condensed. Keep-tail compaction, a Messages API beta on select models (header `compact-2026-09-04`), fits: the app picks a cut point, has the messages before it summarized, and resends the later turns unchanged, thinking blocks included.

The answer to the question is no on a model with preserved thinking. There, the thinking in the kept turns stays valid only while the conditions for kept thinking hold, and one of those conditions restricts where the cut may fall. Two positions meet it: between a reply and the next `user` message, or at the end of a request the app already made. The remaining conditions must hold as well.